In the request dashboard for a crossword-construction app, each outgoing call is colored by category. The developer wants one color for every path that shares the agent service's data rules, and so far he has tagged only the path that holds conversations.

His tag is too narrow. The data handling terms of Claude Managed Agents (beta) apply to three endpoints:

```
/v1/agents
/v1/sessions
/v1/environments
```

All three belong under the same color, with the same two notes in the legend. First, they are not eligible for HIPAA, which holds for all Managed Agents sub-features. Second, they are not eligible for zero data retention (ZDR), except for self-hosted Managed Agents under Legacy ZDR; self-hosted means that the developer's own workers run the sessions' tool calls. The legend can also mention that session transcripts persist until he deletes them.